`sdk.lib` is the library file that a Visual Studio project links against when it uses the Zoom Meeting SDK for Windows. The Zoom plugin's Windows Meeting SDK skill, in Anthropic's knowledge-work-plugins repository, lists it under Project Properties → Linker → Input → Additional Dependencies. It also sets the folder to search, under Linker → General → Additional Library Directories:

```
$(SolutionDir)SDK\$(PlatformTarget)\lib
```

In the skill's project layout, that `lib` folder exists under both `SDK\x64` and `SDK\x86`.